A developer at a game studio wrote a chat bot that announces each newly approved plugin for the company's Claude organization. Some plugins get announced twice, and a few are announced before they have been published.

The cause is how the Compliance API activity feed, `GET /v1/compliance/activities`, reports acceptances into the organization library. On an `org_library_submission_resolved` activity, `publish_completed` tells whether publication had completed when the record was written. If it completed with the acceptance, there is one accepted record and the field is `true`. Otherwise the field is `false` and `published_plugin_version_id` is empty. If publication completes later, a second accepted record with the same `library_submission_id` follows, with `publish_completed` set to `true`. The bot should announce only records where `decision` is "accepted" and `publish_completed` is `true`. To count approvals, it should count distinct `library_submission_id` values instead of records.